Someone on a podcast-transcript search team keeps a spreadsheet with one row per Claude model, listing how much text each accepts and how long its answers can run. A script copies those numbers into the app's configuration, and whenever a new model appears, a person has to retype a row by hand.

Claude Platform offers a programmatic route: the Models API, which lets a developer query a model's limits and capabilities from code. Its reference is at https://platform.claude.com/docs/en/api/models/list.

With it, the script can ask the platform about a model such as Claude Opus 5.6 (`claude-opus-5-6`) instead of trusting the spreadsheet. The published specifications give a handy cross-check during the switch: Claude Opus 5.6 has a context window of 1M tokens and a maximum output of 128K tokens on the synchronous Messages API.